A library consortium keeps its catalog software on its own Git host, served over port 8443. Its self-hosted Claude Managed Agents server lists `git.example.com` in `git.allowed_hostnames`, the setting for Git hosts that a session's repositories can be on. The developer needs to get the port right and to make sense of an odd error seen on a mistyped URL.

An entry without a port allows port 443. To use another port, name it in the entry, as in `git.example.com:8443`. The entry then allows that one port.

The odd error has a plain cause. When a repository URL is on a host that `git.allowed_hostnames` doesn't list, the server returns a `400`, and the message says that the URL must be on `github.com`. It says so even when the setting lists other hosts. Moving the code to GitHub isn't required; the developer should compare the URL's hostname with the list.